A game studio's QA lead, Bram, is setting up a Claude Agent SDK agent to summarize recent bug reports. He has configured the GitHub MCP (Model Context Protocol) server under the name `github` and wants to permit the one tool that lists issues, without a wildcard covering all of the server's tools.

That tool is `mcp__github__list_issues`. In the TypeScript SDK it goes in `allowedTools`, and in the Python SDK it goes in `allowed_tools`:

```python
options = ClaudeAgentOptions(
    mcp_servers={
        "github": {
            "type": "http",
            "url": "https://api.githubcopilot.com/mcp/",
            "headers": {"Authorization": f"Bearer {os.environ['GITHUB_TOKEN']}"},
        }
    },
    allowed_tools=["mcp__github__list_issues"],
)
```

The TypeScript equivalent is `allowedTools: ["mcp__github__list_issues"]`. `GITHUB_TOKEN` holds a GitHub personal access token with read access to the repositories Bram queries. The agent can then handle a prompt such as "List the 3 most recent issues in anthropics/claude-code".